A training coordinator is writing an onboarding sheet for scientists who will design protein binders with Claude, and needs a clear list of inputs that must stay out of a session.

The Binder Gauntlet guide, in Anthropic's anthropics/life-sciences repository, says not to send:

- patient-derived sequences or data
- protected health information (PHI)
- sequences or structures you do not have the right to process
- anything outside your declared use case

The guide explains the PHI rule through the terms of the grant program in which the work runs. During the beta, no Business Associate Agreement (BAA) covers the program. PHI workloads are therefore out of scope, and an organisation set up under a BAA cannot receive a grant. The coordinator's sheet should carry all four items and note that the BAA condition is stated for the beta.